**The setting is called `mail.password`, dotted like all the others, so I take it that it nests in my Kubernetes values file the same way for self-hosted Claude Managed Agents?**

No. Despite the dotted name, `mail.password` is labeled environment only. The server gets it as the environment variable `CMA_MAIL__PASSWORD`, and it never belongs in the settings file.

On Kubernetes, add `CMA_MAIL__PASSWORD` as a key to the `cma-server-keys` Secret, or to the Secret named in `server.secretName` if you've set that. If your values file has `earlierNames: true`, look up the earlier object names first. On Docker Compose, the variable goes in `.env` in single quotes. All the other email settings, `mail.username` included, do go in the settings file, which on Kubernetes means under `config` in your existing `server` block.